A marketing-copy platform has a small agency customer that didn't pass its eligibility check. The developer's first idea is to send the agency's traffic anonymously, with no customer record attached.

Claude Platform's rules for Enterprise Frontier Safeguards (EFS) call for something else. They apply to a customer who isn't eligible, and equally to one who gets neither EFS nor zero data retention (ZDR) from the platform:

1. Create a user profile for the customer if they have none.
2. Leave it unmarked. The mark is how a platform declares a customer eligible.
3. Include the user profile's ID in the customer's requests.
4. Send those requests through the workspace without EFS.

If Access Transparency is on for that workspace or the whole organization, Anthropic can refuse these requests. In that case, the developer asks the Anthropic account team before sending them.